The **Archive** action for an MCP tunnel on Claude Platform is permanent. After an admin archives a tunnel in the Claude Console, the step cannot be undone and the tunnel does not return to service. An MCP tunnel is the research preview feature that routes traffic to MCP servers inside a private network. Because archiving also stops the tunnel from accepting connections at once, it suits a tunnel that is being retired and does not work as a temporary pause.